Claude for Work (Team or Enterprise plans) puts the organization in charge of what its members can use. The organization determines which Claude services and features are accessible in each member's plan account, and it may choose to limit certain functionality. What a member finds available in a Work account therefore reflects decisions made by the organization that holds the plan.